**Questions and answers: reading pulse history back**

*Why does the claude-for-manufacturing plugin store pulse day records?* A scheduled run of its `morning-plant-pulse` skill starts in a fresh session and remembers nothing. The plugin, in Anthropic's claude-plugins-official repository, therefore keeps one record per site per production day, and every later run reads these records to draw the trend on the Operations Command Center dashboard.

*What happens if the pulse runs twice for the same day?* The re-run overwrites the earlier record. The write is a `set` on `record_key`, so the contract says that a second record under the same key cannot arise. It still gives a fallback: a reader that sees two reports both of them and relies on neither.

*What appears for a date that has no record?* A day inside the window with nothing stored is drawn as a gap labelled *no run for this day*. This is not the same situation as a stored record whose `data_complete` field is false, which means that a record exists but the planning, production output or downtime export did not cover the whole production day.

*Can records in an earlier format still be read?* Yes. Each record carries an integer `contract_version`, and the current contract is version 1. Faced with an older version, the reader takes the fields it recognizes and treats the others as absent, following the contracts README.

*Does a provisional figure stay provisional in the trend?* It does. When `output_provisional` is true, meaning that some match behind the output totals rests on an unapproved normalization, the plotted output point keeps the provisional mark that the day's report showed.